Evaluation runs are slow, so the team behind a scooter-repair booking agent accepts any prompt change that wins twice in a row. Shipped improvements keep evaporating.

Two runs can be too few. In Anthropic's tau2-bench retail searches on Claude Sonnet 5, two different prompt edits each reached 79.8% on two runs. On three fresh runs, one scored 74.3% and the other 73.7%. Noise was large even with nothing changed: identical runs of one starting configuration, Claude Sonnet 5 at default effort, differed by up to 5 tasks out of 57. The Claude API skill's `hillclimb` command guards against this by confirming its winner on fresh runs after the search stops. The team can use that command, or rerun its unchanged setup several times to learn the spread and then retest any apparent gain on new runs.